**Doesn't `timeout=(c, r)` in Python's `requests` cap the total time of a call? My raw-HTTP Claude Managed Agents event poller hung well past it.**

It doesn't cap total time. `requests` `timeout=(c, r)` and `httpx.Timeout(n)` are per-chunk read timeouts. They reset on every byte, so a trickling connection can block indefinitely without tripping them. For a hard deadline on raw-HTTP polling of Claude Managed Agents events, track `time.monotonic()` at the loop level and bail explicitly:

```python
import time

max_seconds = 300  # your own limit
deadline = time.monotonic() + max_seconds
while True:
    if time.monotonic() > deadline:
        raise TimeoutError("polling deadline exceeded")
    ...  # read and handle events
```

Where you can, use the SDK's `sessions.events.stream()` and `sessions.events.list()`, which are preferred over hand-rolled HTTP.